**Glossary: reading the specification sheet of Claude Haiku 5.5**

**Adaptive thinking.** A mode in which the model itself decides how much to think. Claude Haiku 5.5 supports it.

**Comparative latency.** A speed rating relative to the current lineup. Claude Haiku 5.5 holds the top rating, Fastest, ahead of Claude Sonnet 5.6 (Fast) and of Claude Opus 5.6 and Claude Fable 5.2 (both Moderate). Real latency varies with how long the prompt is, how long the output is, and the thinking effort.

**Context window.** For Claude Haiku 5.5 it is 1M tokens. On the current tokenizer, which arrived with Claude Opus 4.7, that equals roughly 555k words or 2.5M Unicode characters. A 600k-word archive is therefore too large, even though models before that tokenizer fit about 750k words in 1M tokens.

**Effort.** The parameter that steers adaptive thinking. The Claude API default for Claude Haiku 5.5 is `medium`.

**Extended thinking.** The manual mode on earlier models, controlled with `budget_tokens`. It is a different mechanism from adaptive thinking.

**Input → output.** The kinds of content going in and coming out. Claude Haiku 5.5 accepts text and images and generates text.

**Max output.** The limit on generated tokens on the synchronous Messages API, which is 128K for Claude Haiku 5.5.

**Reliable knowledge cutoff.** The date through which a model's knowledge is most extensive and reliable. It is June 2026 for Claude Haiku 5.5, the same month as its training data cutoff.